Yuki wrote a careful testing procedure for Claude Code and keeps it on her laptop. Whenever a colleague joins, she sends the file over chat, and the copies soon drift apart.

Claude Code's per-directory skills remove the hand delivery. A skill is a folder of instructions that Claude loads on demand when relevant, and it lives under `.claude/skills/` inside the directory it concerns. Yuki should commit the skill alongside that area's code, so that anyone who clones the repository gets it.

How to divide skills follows the repository's shape. A monorepo can have one set per package:

```text
packages/api/.claude/skills/
packages/web/.claude/skills/
```

A large single-tree codebase has one set per subsystem instead, such as `src/db/.claude/skills/`. Yuki's repository is a monorepo and her procedure concerns the API package, so she commits it under `packages/api/.claude/skills/`.